**Q: After all those years training people on Skyline, what did Brendan MacLean conclude about bringing Claude onto a huge codebase?**

He learned that building context with Claude works the same way as onboarding a new hire. Nobody would hand a new developer a 700,000-line codebase and expect results on day one. The workable approach is to find a contained project, walk the newcomer through it, and expand their scope as their understanding grows. MacLean reached this after 17 years of onboarding developers to Skyline, the protein analysis software of the University of Washington's MacCoss Lab, and more than a year of applying the same methodology to Claude Code.